`GET` and `POST /v1/organizations/ip_allowlist`, the beta Claude Admin API calls for the IP allowlist, have to be sent from an address on the list for as long as the allowlist is on. The rule covers reading as well as updating. IPv4 and IPv6 are listed separately: a range like `198.51.100.0/24` handles IPv4 traffic, and IPv6 traffic needs its own entry, such as `2001:db8::/48`.